# Rollout plan: narrowing package access for a build agent

**Starting point.** A build agent on Claude Managed Agents (beta) runs in a cloud environment with `limited` networking. `allow_package_managers` is `true`, and `allowed_hosts` includes `*.example.net`, a shared-hosting domain. The agent has `bash` and installs dependencies as it works. The environment's `packages` setting is empty.

**Why change it.** With `allow_package_managers` on, sandbox code reaches all repositories and paths on `github.com`, `gitlab.com`, and `bitbucket.org`, where anyone can publish and where files can be uploaded. Access is granted by host, not by operation, so `git push` and package publishing are possible toward any allowed host. A command can supply its own credential, even one planted in text that the agent read, and the sandbox can use it. A prompt injection could copy files out this way.

**Steps.**

1. Confirm that `packages` (C#, Go: `Packages`) lists nothing. If it did list packages, `allow_package_managers` would have to remain `true`.
2. Set `allow_package_managers` to `false`.
3. Add only the registry hosts that the agent installs from, for example `registry.example.com`, to `allowed_hosts`.
4. Drop the `*.example.net` entry. Replace it with exact hosts that the team operates or trusts, if any are needed.
5. Set the permission policy on `bash`, since the agent keeps that tool.
6. Stop every session that began before the change, then start fresh ones.

**Completion criterion.** Step 6 is required, because a session already running can continue under the old limits until it ends.